**Q: Some Claude Code sessions never produce a `claude_code.retention_sweep` event. I assumed that just means there was nothing to delete. Right?**

That isn't the reason. A retention cleanup sweep that removes zero files still emits the OpenTelemetry event (Claude Code v2.1.227 or later). The sweep deletes transcripts and other data older than `cleanupPeriodDays`, and it runs in the background no more than once per session.

Silence can come from timing or from the launch mode. When any session on the same machine ran the sweep within the last 24 hours, Claude Code holds the new session's sweep back for at least 10 minutes, and a session that exits before then sends nothing. Running `claude -p` with `--bare` doesn't perform the sweep at all, so those runs emit no event either.